A crossword-puzzle publisher runs an agent that tests candidate grids with scripts in a hosted container. Weeks after a batch finished, the developer notices that the record of each run still exists and wonders whether something failed to clean up.

Nothing failed. The agent runs on Claude Managed Agents (beta), where each run is a session, and sessions are stateful resources. A session's transcript persists until you delete it, so old transcripts remaining in place is the expected behavior.

This statefulness is stated together with the product's zero data retention (ZDR) status. Claude Managed Agents is not eligible for ZDR, with one exception: self-hosted Managed Agents under Legacy ZDR. The publisher's grids are tested in cloud sandboxes, so that exception does not cover them. When the developer wants a transcript gone, the step is to delete it.